A translation-memory vendor cut per-request spend sharply by summarizing conversations sooner on Claude Haiku 5.5, and now assumes that shorter prompts alone explain it.

The price tier explains most of it. Claude Haiku 5.5 charges long context prices for prompts over 100,000 tokens, and lowering the trigger for compaction at a token threshold on the Messages API keeps prompts below that size. In Anthropic's October 21, 2026 test, cost per request was $0.00605 USD at the default 150,000-token trigger and $0.00181 USD at 90,000, measured from the request after the first compaction through the last compaction.

Repricing every prompt at the rates for prompts up to 100,000 tokens brings the default down to $0.00206 USD per request. On that basis a 90,000 trigger would save only 12%. The vendor should forecast the large drop only where prompts would otherwise cross 100,000 tokens.